Three side effects could follow a new device profile in Claude Desktop 6.28899.2, released 2026-11-19. Setup's settings, including the provider connection, were replaced, so the profile had to supply all of them itself. WSL sessions were blocked on a computer receiving its first profile unless `disableWslSessions` was `false` machine-wide. Code's shell commands on macOS and Linux lost network access, where Setup had held the settings, until the profile set `coworkEgressAllowedHosts`. A profile carrying either of that release's new keys, `autoModeRules` or the Beta `sshHostSandboxUnavailable`, was enough to replace Setup's settings.